**Forward proxy credentials and exclusions for an MCP tunnel**

Some forward proxies demand credentials. For a Claude Enterprise MCP tunnel on Docker Compose, the preferred way to handle that is a rule allowing the tunnel stack to pass with no credentials at all. Engineers may also wonder whether internal destinations such as their MCP servers have to be exempted from the forward proxy. They don't, because connections to Anthropic are the only ones sent through it, and for that reason the deployment can go without a `NO_PROXY` variable.